**Where the data sits after reading an MCP resource**

After a Python client reads a resource from a Model Context Protocol (MCP) server, the data and its metadata, including the MIME type, are not the response object itself. They are inside a list on that response, and in the typical case the first entry is all the client has to look at. The list is named `contents`, so with the response stored in `result`, the client takes index 0:

```python
resource = result.contents[0]
```